**Q: Async tools through our own model gateway on self-hosted Claude Managed Agents: supported?**

No. Async tools are available with four inference providers: `anthropic` (the Claude API), `bedrock`, `vertex`, and `foundry`. When `inference.provider` is `gateway`, omit the `async_tools` field as you create a session. The same instruction applies if you run in AWS GovCloud, even though `bedrock` supports async tools in general.

Look for the field under the name your SDK language uses:

- Java and PHP: `asyncTools`
- C# and Go: `AsyncTools`

Custom tools, MCP tools, and the tools your workers run remain available through a gateway, since those work with every provider.